Mercado Libre's development team was reshaped by the move to Claude-written code, according to Anthropic's case study, with 30% of managerial roles contributing code again. The case study also quotes the company on the effect on senior staff: "Productivity gains with AI have put our most senior engineers back to building code, not just reviewing it."